Agent connectors are where Claude's tool access comes from in the claude-tag-oncall plugin for Claude Tag (@Claude in Slack), according to the plugin's README. They are connections that a workspace admin sets up once for Claude, under Claude's own identity. Because of that, they work in every channel and every session. If a tool has no connection, Claude relies on whatever the people present can paste, export, or link.